Nutrient DWS is described on the Claude marketplace as "A local Claude Desktop extension for document processing with Nutrient." It runs as a stdio MCP server. MCP stands for Model Context Protocol, and stdio means that the server communicates over standard input and output. Two traits thus define how Nutrient DWS is delivered: it is a local extension for Claude Desktop, and its form is an MCP server using stdio.